CIMD stands for Client ID Metadata Document, a way for an MCP host to identify itself in OAuth 2.0. The host publishes its client metadata at an HTTPS URL and uses that same URL as its `client_id`. The authorization server fetches the document, validates it and proceeds with the auth-code flow. No registration endpoint is involved and no client records are stored. As Anthropic's `build-mcp-server` skill notes, MCP spec 2025-11-25 promoted CIMD to SHOULD, making it the preferred approach.